A fund administrator wants junk airdrops kept out of the books and opens the file of approved mappings to see how that is written. In the tres-erp-rule-suggestions skill of the TRES Finance plugin for Claude Code, `rules.json` is a JSON array of rules, each with `name`, `conditions`, `accounts` and `is_ignore`. Only condition keys that have values are included, such as `tags`, or `asset_class` entries with `name` and `verification_status`.

Setting `is_ignore: true` makes an ignore rule, whose matching transactions are excluded from the journal:

```json
{
  "name": "Spam",
  "conditions": {
    "tags": ["SPAM"]
  },
  "accounts": {},
  "is_ignore": true
}
```

The catch-all rule is marked with `"is_default": true`, which the upsertRule mutation creates as `type: "DEFAULT"`.